**The `iam/` directory of the release archive**

`iam/` is a directory in the self-hosted Claude Managed Agents archive with one file for each secret manager. The files help give the server a single identity confined to the name prefix reserved for its secrets.

- `aws-secrets-manager-policy.json`: replace the placeholders, then attach the policy to the identity that the server runs as.
- `hashicorp-vault-policy.hcl`: replace its placeholders and attach it to the server's identity in the same way.
- `gcp-secret-manager-role.yaml`: run the commands found in its comments.